**If I cancel Claude Pro, let it run out, then sign up again, what currency do I get?**

You get the one that a brand-new subscriber in your region would get. Once your previous plan has been canceled and its term has ended, buying a Claude Pro, Max, or Ultra plan on the web puts you on the same currency as new subscribers where you are. If your region offers new subscribers more than one currency, you have those same options. This is how existing subscribers change currency, since some of them pay in one that new subscribers in their region wouldn't be offered. The old term has to be over before you re-purchase.